Cell types may be unevenly represented among the technologies or studies (systems) being integrated. A table of the distribution for each system reveals this: `pd.crosstab(adata.obs["system"], adata.obs["cell_type"], normalize="index")`. Two options apply when the imbalance is very strong. One is to subsample until the data are balanced, and the other is to run scANVI with labels so that rare cell types are preserved. The check and both options are given in the sysVI reference of the scvi-tools skill, part of the bio-research plugin in `anthropics/knowledge-work-plugins`.